**Does Claude Code make the API re-read my whole conversation every turn? That sounds slow and pricey.**

Your full history is part of every request, but Claude Code uses prompt caching so the API doesn't have to process all of it from scratch. With no caching, each turn would mean reprocessing everything said so far. With caching on, the API reuses the content it already handled, charges that re-read at the cached token rate, and does full processing only on the part that changed. The result is that Claude Code responds faster and costs less to run over the course of a session.